**Running an agent's tools in an environment you configure**

A team may want tool execution, and the files involved in it, to run in an environment it has set up itself while Anthropic continues to run the agent loop. Claude Managed Agents supports this division. The agent loop remains on Anthropic's infrastructure, and the tools run in a customer-controlled sandbox in place of Anthropic's. The feature behind this arrangement is self-hosted sandboxes, which Anthropic announced in public beta on May 19, 2026.